# Worked example: one billing cycle on a Claude Team plan

A design studio has a Claude Team plan with 10 seats. This example follows its charges through a single billing cycle.

**Start of the cycle.** Anthropic charges the payment method on file at the beginning of the cycle. The amount depends on how many seats the plan has at that moment, so the studio pays for 10.

**A new hire joins partway through.** With all 10 seats in use, the studio adds an eleventh member. The charge doesn't wait for the next cycle: the prorated amount is billed immediately. Upgrading a seat mid-cycle works the same way, with an immediate prorated charge.

**A contractor leaves.** Removing the contractor produces neither a credit nor a refund. What the studio gets back is the seat, which is now free to assign to another person.

**A developer asks about the monthly API credits.** These credits are shown in the Claude Console. They are listed under Settings > Billing in the Console organization linked to the plan, each with its amount and expiry date. The API usage is never charged to the Claude plan, so it adds nothing to the studio's Team plan bill.

**The bookkeeper needs the paperwork.** An organization owner fetches the invoice in four steps:

1. Find the Invoices section.
2. Click "View" beside the invoice to open.
3. Wait for the new Stripe tab to open.
4. Click "Download invoice."